Every month, a business analyst copies figures from dashboards into an internal report on who uses Claude and what it costs. She wants a script to fetch them, and she needs more than Claude Code alone.

If her company is on the Enterprise plan, the Claude Enterprise Analytics API fits. It returns per-user reports on engagement, usage, and cost for the organization across Claude surfaces, and Claude Code is one of those surfaces. Access is set up by a Primary Owner, who enables the API and creates a key with the `read:analytics` scope.

The plan matters: this API isn't available on the Teams plan, even though Teams and Enterprise share the same Claude Code analytics dashboard at claude.ai/analytics/claude-code.